The statement `DELETE FROM store_config WHERE key = 'worker_token_key';` removes the key that signs workers' tokens from a restored self-hosted Claude Managed Agents database, and the server then creates a new key when it starts. Run it if you replaced that key after the backup was taken. On Kubernetes, connect to `<database>` as `<role>` and execute it. On Docker Compose, use this command from the old Compose directory:

```bash
echo "DELETE FROM store_config WHERE key = 'worker_token_key';" \
 | docker compose exec -T postgres sh -c 'psql -U "$POSTGRES_USER" -d "$POSTGRES_DB"'
```